**Estate and tax data in a `/pre-meeting` prep document**

Claude for Financial Advisors is an Anthropic plugin of ready-to-run workflows for Claude Cowork. Its `/pre-meeting` skill builds a prep document for a client review, and part of that document comes from the firm's estate platform, for example Wealth.com. The skill asks Claude for two things from that platform, and they follow different clocks.

The first is the look-back report, which is tied to the most recent filed tax year. The review's timeframe does not change this: a quarterly, annual or ad hoc review all use the latest filed year. Claude pulls these items as the platform reports them:

- the tax year and filing status
- AGI (adjusted gross income) and taxable income
- federal and state tax
- capital gains, dividends and deductions
- the federal and state bracket tables

The second is a read of the platform's document inventory, and this one does follow the review window. Claude collects the documents uploaded within that window and records the type and dates of each.

A strict rule governs the numbers. Every figure is cited to the estate platform and to its tax year. The skill forbids Claude from recomputing a figure or estimating one it wasn't given, so a number the platform did not return is not filled in from Claude's own arithmetic.

The skill also marks the limit of the look-back report. It exists only for filed tax returns. A trust, a will or any other estate document never has a look-back.